A bookkeeping app reconciles invoices with a Claude Fable 5.1 agent. While it works, the interface cycles through hard-coded phrases like "Still working…" that say nothing about real progress. The developer wants a live line showing what the agent is actually doing.

Claude Fable 5.1 already writes short notes between tool calls, returned as progress-update `thinking` blocks. They are empty under the default `thinking.display` of `"omitted"`, so she has to request them. One option is in beta:

```text
thinking setting: display: "updates"
beta header:      thinking-display-updates-2026-08-18
```

With that set, the app renders each non-empty `thinking` block as a status line, replacing the canned phrases.

The other option is `display: "summarized"`. It returns the same progress updates together with summarized reasoning. For a simple status line, `"updates"` fits; if the app also has a place to show how the model reasoned, `"summarized"` provides both.